In his first week on a logistics team, Kwame has opened a pull request and doesn't know what stands between it and a merge. The repository uses Claude Approvals, which gives him a short loop to follow.

1. He reads the title of the **Claude Approvals** check, the text beside its name, which says where the pull request stands.
2. He does what that status calls for. That might mean asking someone with write access to approve, fixing the findings that Code Review posted, or waiting for a review to finish.
3. He reads the status again, since the title can change at the next evaluation, such as after a push or an approval.
4. Once the check passes, he merges as the repository's GitHub rules allow.

Where the repository's policy allows it, Claude can also post an approving review.